An administrator named Farid has rolled out Claude Code through his company's cloud provider account, where the default Haiku model isn't available. Developers keep asking Claude how Claude Code's own features work, and he wants to know which model handles those questions.

Such questions go to claude-code-guide, a built-in helper agent that Claude uses when you ask about Claude Code features. It normally runs on Haiku. The agent can switch models when two conditions both hold: the default Haiku isn't available in your cloud provider account or LLM gateway, and you haven't pinned one. It can then use the value of the `CLAUDE_CODE_SUBAGENT_MODEL` variable, or else your conversation's model.

If Farid hasn't pinned a Haiku model, those two fallbacks are where claude-code-guide can land.